A fitness coaching platform records a region, an owner and an experiment name on each of its workout agents. Its homegrown helper fetches every label, edits one, and writes the full set back for fear of losing the others.

That round trip is unnecessary with Claude Managed Agents (beta). An update merges the agent's `metadata` key by key. A key in the request is added or updated, a key left out is kept, and a key set to `null` is deleted. Changing the owner and ending the experiment takes one Python call:

```python
client.beta.agents.update(
    agent.id,
    metadata={"owner": "strength-team", "experiment": None},
)
```

The `region` key survives untouched. Leaving `experiment` out would not have removed it; only the `None` value does. Without `version` in the request, two concurrent updates to the same key keep the later value, with no error to either caller.